Choosing between Claude Opus 5.6 at $4 input and $20 output per million tokens and Claude Sonnet 5.6 at $2 and $10 is easy to start from the headline numbers. A budget usually needs more than two rows, though. When a developer wants every Claude model price in one list, the destination is the Claude Platform Pricing page, located at https://platform.claude.com/docs/en/about-claude/pricing, which is where the full price list is kept.